**`toolset_name` on browser tool results**

`toolset_name` appears on each `tool_result` that answers a member call of the Claude API's browser use tool (`browser_toolset_20260801`). Members are the toolset's individual tools, such as `left_click`. The value must be exactly `"browser"`, and only member results may carry the field. Leaving it out, changing the value, or adding it to a result for a non-member call causes an `invalid_request_error`.

```json
{
  "type": "tool_result",
  "tool_use_id": "toolu_01EgTXj1FjE2FCTt2zNFWLao",
  "toolset_name": "browser",
  "content": [{ "type": "text", "text": "Clicked element ref_5." }]
}
```